**Q: For ages I've gotten JSON out of Claude by defining a dummy tool and forcing a call to it. The tool never runs. Claude Sonnet 5.5 rejects that request. What now?**

Use structured outputs, configured through `output_config.format` in the Claude API request. When a forced tool call existed only to extract JSON, structured outputs are its replacement.

Your trick fails because Claude Sonnet 5.5 returns a 400 for `tool_choice` `{"type": "tool", "name": ...}` and `{"type": "any"}`. The same holds for Claude Sonnet 5.6, Claude Opus 5.6 and 5.5, Claude Fable 5.2 and 5.1, and Claude Mythos 5.2 and 5.1.

For a real tool that has to run, the route is different: `{"type": "auto"}`, a prompt that asks for the tool, and a retry if no call was made.